**S3 refuses the sandbox in a Bedrock Managed Agents session**

If a bucket belongs to an account other than the one that created the session, or S3 turns away the execution role that the sandbox uses, a beta Managed Agents session on Amazon Bedrock cannot run tools in that sandbox before it has started successfully. To find the entry at fault, check `path` on the error, which holds its `mount_path`, or null if the service could not determine it. The `session.error` event for this situation has the error type `s3_access_denied_error`.